**Q: Loading exported Claude API spans into a warehouse table. What should the unique key be?**

Use the pair of trace ID and span ID. The Claude API's delivery rule for OpenTelemetry destinations (the OTLP endpoints you register to receive spans) is at least once, which means the same span can reach your endpoint more than once. Two records with the same trace ID and the same span ID are copies of one span, so keep one and discard the rest.

The trace ID alone isn't enough, since one trace can hold several different spans, such as your application's span, the SDK span inside it and the API span inside that. Export is also best effort, so a deduplicated table can still be missing spans that were lost before delivery.